The progress chart for a fitness-plan generator on the Claude API shows two lines. Scores on the cases used for tuning have risen nicely, while scores on the cases kept aside have not moved. The team had built its tuning set from whichever cases did worst at the start.

A healthy gain on the train set with a flat held-out set is the symptom of an eval train/test split selected by low baseline score. Cases chosen for scoring badly regress to the mean and "improve" on re-run by chance alone, and fixes drawn from them target the tail rather than the whole population.

The remedy is a new split drawn at random, stratified by `tags[0]` (the first tag on each case). Before round 1 of the next hillclimb, the team should confirm that baseline train and test means agree within noise.